# Specification: reconciling plugin access from a desired-state file

This tool reads a file that lists who should be able to use each organization-owned plugin in a Claude Enterprise organization, then makes the Plugins API match. Each entry is an installation setting: a plugin, a target (the organization or one group) and a preference.

**R1. Read actual state from the settings list.** The tool calls `GET /v1/organizations/plugins/{plugin_id}/installation_settings` (scope `read:plugins`), which returns group settings and the plugin's own organization-wide setting by `created_at` descending. The `target_type` filter takes `organization` or `rbac_group`. The Python SDK pages automatically:

```python
for setting in client.organization.plugins.installation_settings.list(plugin_id):
    print(setting.plugin_id, setting.installation_preference)
```

**R2. Match on `(plugin_id, target)`.** A `plugin_installation_setting` has no `id`. Its fields are `plugin_id`, `target`, `installation_preference`, `created_at` and `updated_at`. A group write passes the target first:

```python
client.organization.plugins.installation_settings.update(
    "rbac_group_01F3xQqQzXyWvUtSrQpOnMlK",
    plugin_id="plugin_01Hq3vX8kZcN2mB7pR4tY9wL",
    installation_preference="available",
)
```

**R3. Treat "inherit" as its own state.** A missing organization-wide entry means that the plugin follows its marketplace's default. The tool must not fill that gap with a copy of the default: any write to `organization` sets `organization_installation_preference_inherited` to `false` and cuts the plugin off from later default changes. To apply "inherit", the tool removes the organization-wide setting, which does not touch group settings.

**R4. Serialize writes per plugin.** Simultaneous writes for one plugin are handled one after another, and some can come back as `503` with `x-should-retry: true`. The tool waits a second or two and resends those.

**R5. Detect drift without the plugin's `updated_at`.** Setting changes do not move it. Settings also record no actor, so the person or key behind a change is found on the Activity Feed's `plugin_installation_preference_updated` event.